Domain verification by a Claude Enterprise organization can block signing in with Claude (Beta Service) for some people. The block applies when two conditions hold together: the person belongs only to Claude Enterprise organizations, and one of those organizations has verified the person's email domain. Such a person can't approve any sign-in request. This is one example of people who can't approve, and an app should offer another way to log in when the redirect returns `access_denied`.